**Does the per-user analytics API only cover chat, or can I see which Claude products each person uses?**

It goes well beyond chat. Each row from the Claude API's List User Activity endpoint (`GET /v1/organizations/analytics/users`, Claude Enterprise plan, `read:analytics` scope) splits activity into objects by product: `chat_metrics`, `claude_code_metrics`, `cowork_metrics`, `design_metrics`, `office_metrics` and `science_metrics`.

There is also `chat_cowork_unified_metrics`, with `chat` and `sessions` parts, for activity recorded while members had Chat and Cowork unified turned on. The optional `claude_tag_metrics` object covers Claude Tag in Slack and is omitted on deployments that do not offer Claude Tag reporting.

The example row identifies the person in a `user` object:

```json
"user": {
  "id": "id",
  "email_address": "email_address",
  "type": "user"
}
```